Inside a batch action from the Claude API's computer use or browser use toolset, any of the turn's member `tool_use` or `tool_result` blocks may carry `cache_control`, the prompt caching marker. Wherever it sits, the breakpoint takes effect at the end of the batch. Several markers in one batch consequently behave as a single breakpoint, while each of them still counts against the limit of four breakpoints per request. Use one at most in any turn.